Letting a sandboxed process create, change and delete files in its working tree on Windows takes an inheriting `MODIFY` ALLOW entry, covering `READ|WRITE|EXECUTE|DELETE`. Anthropic Sandbox Runtime (srt) leaves `FILE_DELETE_CHILD` out of that grant as an extra layer behind its deny stamps (the DENY entries on denied paths); the omission does not protect the root of the tree. The setting that produces this access control entry is `filesystem.allowWrite`. Read access alone, an inheriting `READ|EXECUTE` ALLOW entry, comes from `filesystem.allowRead`.